`client.beta.organization.analytics.usage.list` is the method in the `beta` namespace of the Anthropic Python SDK that lists usage rows from the Usage and Cost Analytics API. It accepts a start time, an end time, a bucket width, workspace IDs and a grouping. This call lists daily usage for one Claude Platform workspace:

```python
import anthropic

client = anthropic.Anthropic()

rows = client.beta.organization.analytics.usage.list(
    starting_at="2026-09-01T00:00:00Z",
    ending_at="2026-09-08T00:00:00Z",
    time_bucket_width="1d",
    workspace_ids=["wrkspc_01JwQvzr7rXLA5AGx3HKfFUJ"],
    group_by=["workspace_id"],
)

for row in rows:
    print(f"{row.starting_at} {row.group.workspace_id}: {row.usage.total_tokens}")
```

The loop reads three values from each row: `row.starting_at`, `row.group.workspace_id` and `row.usage.total_tokens`.